Lucía builds a writing coach for novelists. An author discusses chapter three on Monday, closes the app, and returns on Thursday expecting to continue the same discussion. So far Lucía has been starting a fresh conversation on every visit.

The Claude Agent SDK V2 Session API, whose TypeScript functions begin with `unstable_v2_`, has a function for returning to an existing session. `unstable_v2_resumeSession` takes the session ID as its first argument and an options object as its second:

```typescript
await using session = unstable_v2_resumeSession(sessionId, { model: 'sonnet' });
```

`sessionId` identifies the earlier session, and `{ model: 'sonnet' }` sets the model. Lucía calls this function in place of `unstable_v2_createSession` when the author comes back. The hello-world-v2 example in the anthropics/claude-agent-sdk-demos repository shows session persistence when run with `npx tsx v2-examples.ts resume`.